# Worked example: streaming file contents through a manual tool loop in Python

A developer wants `claude-opus-5-6` to write files through the Claude API and wants to watch the contents appear token by token. The project does not use the Python SDK's tool runner, which is exactly the case for a manual streaming loop. In such a loop every user-defined tool gets `eager_input_streaming: True`, so that its input streams as generated.

```python
tools = [{
    "name": "write_file",
    "description": "Write text to a file at the given path",
    "eager_input_streaming": True,
    "input_schema": {
        "type": "object",
        "properties": {
            "path": {"type": "string"},
            "contents": {"type": "string"},
        },
        "required": ["path", "contents"],
    },
}]
```

Within `client.messages.stream(...)`, events of type `input_json` carry input fragments in `event.partial_json`, which the loop prints.

Suppose the output limit is reached midway through `contents`. The SDK's tolerant parser still returns an object, but a partial one. The stop reason reveals this:

```python
if response.stop_reason == "max_tokens":
    raise RuntimeError("tool input may be truncated")
```

On another run the input is complete and matches the schema, but `path` is `../../notes.txt`. Schema validation accepts any string and says nothing about where the path leads. Because the model supplied it, the tool treats it as untrusted and confines it to the project root before writing:

```python
from pathlib import Path

ROOT = Path.cwd().resolve()

def write_file(path, contents):
    target = (ROOT / path).resolve()
    if ROOT not in target.parents:
        raise PermissionError("path is outside the project root")
    target.write_text(contents)
```